**Every time Claude Code publishes an artifact, a browser window pops up on me. Can I turn that off?**

Yes. Claude Code reads an environment variable called `CLAUDE_CODE_ARTIFACT_AUTO_OPEN`, and a value of `0` stops it from opening the browser automatically when a new artifact is published. On macOS, Linux or WSL, set it in your shell before you launch:

```bash
export CLAUDE_CODE_ARTIFACT_AUTO_OPEN=0
claude
```

A shell export lasts for that terminal session only. To have the choice apply every time `claude` runs, put it under the `env` key of a settings file such as `~/.claude/settings.json`:

```json
{
  "env": {
    "CLAUDE_CODE_ARTIFACT_AUTO_OPEN": "0"
  }
}
```